**`additionalRedirectReferrerHosts` in `bootstrapOidc`**

`additionalRedirectReferrerHosts` is a string attribute of Claude Desktop's `bootstrapOidc` object (since 1.10628.0), which configures OpenID Connect sign-in to a bootstrap server. It lists hostnames, separated by spaces, that are also accepted as the referrer of the sign-in callback, besides the host of the authorization URL. Should the app reject a callback because of its referrer, the app log names the rejected host; add that hostname to the list. These hostnames are placeholders:

```json
"additionalRedirectReferrerHosts": "login.example.com sso.example.com"
```